If you know ahead of time which domains an API key belongs to, tell Claude Managed Agents, and it will substitute the vaulted key only on outbound requests to those hosts. This strongly recommended setup prevents the key from ever reaching an unauthorized host. Some jobs can't list their domains in advance, and those can lift the host limit. Both choices go in the `networking` field of the `environment_variable` vault credential: `{"type": "limited", "allowed_hosts": [...]}` for a known list, `{"type": "unrestricted"}` otherwise.